`Anthropic::BaseModel` is the superclass for a tool's input schema in the Anthropic Ruby SDK. Fields are declared with `required`, and `Anthropic::InputSchema::EnumOf[...]` lists the values a field can take. The tool that Claude uses subclasses `Anthropic::BaseTool`, points to the schema with `input_schema`, and reads the fields inside `call`.

```ruby
class CalculatorInput < Anthropic::BaseModel
  required :lhs, Float
  required :rhs, Float
  required :operator, Anthropic::InputSchema::EnumOf[:+, :-, :*, :/]
end

class Calculator < Anthropic::BaseTool
  input_schema CalculatorInput

  def call(expr)
    case expr.operator
    when :+ then expr.lhs + expr.rhs
    when :- then expr.lhs - expr.rhs
    when :* then expr.lhs * expr.rhs
    when :/ then expr.lhs / expr.rhs
    else raise ArgumentError, "Unsupported operator: #{expr.operator}"
    end
  end
end
```